**My agent's HTTPS calls come back 403 inside a Managed Agents sandbox, yet it reads the GitHub repo I attached just fine. What's happening?**

That pattern matches `limited` networking with nothing else configured. In a Claude Managed Agents (beta) cloud environment, `"networking": {"type": "limited"}` on its own allows no hosts at all. Resources attached to the session are unaffected: files, memory stores and GitHub repositories remain available, which explains the repo.

When the sandbox sends a request on port 80 or 443 and it is refused because the host isn't allowed, the response is a 403 that names the blocked host. Read that name, and if the agent should reach it, list it in `allowed_hosts` within `networking`.